**Questions about who stores, reads and reviews data under Enterprise Frontier Safeguards**

These answers apply to Enterprise Frontier Safeguards (EFS), a beta offering, on Claude Platform on AWS.

*Do we have to supply both a bucket and an encryption key?*
Only the bucket is mandatory. A workspace with no key of your own uses an Anthropic-managed key. Both resources are added in the Claude Console, on the Data retention page, with **Organization** selected at the top.

*If the data lands in our bucket, can we read all of it?*
No. The workspace has two storage settings, and you choose your bucket under each. **Sealed Safety Data storage** receives prompts, responses and model reasoning encrypted in Anthropic's format. Your team can't read that data, although it sits in your bucket. **Safety Case and Transcript storage** receives the Transcripts and Safety Cases, which your team can read.

*Does Anthropic keep reviewing our prompts?*
Anthropic Human Review is review by a small, specialized team at Anthropic. The Claude Console turns it off for the workspace when you save EFS, and under EFS it is always off. After the change takes effect, that team stops reviewing the workspace's new prompts and responses.

*Who handles Safety Cases after that?*
Your team does. Reviewing them becomes your organization's job from that point.

*What records access by Anthropic staff?*
Access Transparency records Anthropic personnel access to the data that it covers. Enabling EFS turns it on for the workspace if it isn't on already, and you can't turn it off afterward. It depends on the Compliance API: while that API is off, Access Transparency can't turn on, so Anthropic refuses the save.